**Q: We have a handful of test commands plus some team habits about when to do what. I'm tidying our CLAUDE.md using the claude-md-improver skill's templates and can't decide where these notes go. Any suggestions?**

Split them between Testing and Workflow. The templates of the claude-md-improver skill, in the claude-md-management plugin of Anthropic's claude-plugins-official repository, use the Testing section for the testing approach and commands: each test command is listed with what it tests, along with testing conventions or patterns. The Workflow section documents development workflow patterns, such as when to do something and the preferred approach for a task.

```markdown
## Testing

- `<test command>` - <what it tests>
- <testing convention or pattern>
```

```markdown
## Workflow

- <when to do X>
- <preferred approach for Y>
```